One Rust application may want no automatic retries to the Claude API at all, while another wants five on a particular call instead of the default two. The beta Anthropic Rust SDK handles both with the same method name. Passing `0` on `ClientBuilder::from_env()` disables retries for the client, and passing `5` after `create(params)` raises the limit for that request; in each case the method is `max_retries()`.

```rust
// One request, five retries:
let message = client.messages().create(params).max_retries(5).await?;
// Whole client, retries disabled:
let client = ClientBuilder::from_env().max_retries(0).build()?;
```